"Set benchmarks for the progress that matters to you" is the part of AI Fluency for Scientists (beta) on Claude Academy in which learners create a personal benchmark. The course reasons that new models come out often and that their public scores say little about one's own work. A personal benchmark is a repeatable way to measure whether AI is improving at the tasks one cares about, and it shows in minutes whether a new model is better.